**What the HIPAA configuration leaves in place: cloud provider and GitHub credentials**

The HIPAA configuration for Claude Enterprise, in its unified or earlier form, removes Anthropic credentials from the processes that Claude Code starts, but it doesn't remove cloud provider or GitHub credentials. A command that pushes to GitHub or calls another service still works with that developer's access. The organization's Business Associate Agreement (BAA) with Anthropic doesn't cover the data that such a command sends there.